Thirty days is the upper limit for a chat to be erased from Anthropic's back-end systems after a user on a consumer plan like Claude Pro or Claude Free removes it. The visible change comes sooner, because the chat leaves the conversation history right away. Both effects follow from the same action, deleting a conversation in Claude.